`dotnet run` executes the program at the end of the standard C# quickstart for the Claude API. By that point two earlier commands have prepared the project: `dotnet new console` and `dotnet add package Anthropic` provide the `.csproj` file and the reference to the Anthropic C# SDK package. The code that `dotnet run` executes is whatever the developer wrote in `Program.cs`.

```bash
dotnet new console
dotnet add package Anthropic
# edit Program.cs
dotnet run
```